**Reviewing a colleague's Java code: it starts at `MessageCreateParams.builder()` but ends up as `StructuredMessageCreateParams<BookList>`. Typo?**

That's correct code for structured outputs in the Claude Java SDK. Passing a class to `.outputConfig(...)` makes `.build()` return params typed to that class:

```java
static class BookList {
    public List<String> books;
}

void main() {
    StructuredMessageCreateParams<BookList> createParams = MessageCreateParams.builder()
        .model(Model.CLAUDE_OPUS_5_6)
        .maxTokens(2048)
        .outputConfig(BookList.class, JsonSchemaLocalValidation.NO)
        .addUserMessage("List some famous late twentieth century novels.")
        .build();
}
```

Nobody hand-writes the JSON schema here. The SDK generates it automatically from `BookList`, aligned with the subset of JSON Schema that structured outputs supports. The second argument in this example, `JsonSchemaLocalValidation.NO` (imported from `com.anthropic.core`), switches off the SDK's local schema check for compatibility issues; the Claude API still validates the schema on receipt.